While reviewing a pull request, platform engineer Hana sees that a teammate wants one Terraform lookup of agent memories on Amazon Bedrock to send extra beta header values. She asks where those values belong and whether they would replace the ones already being sent.

They belong in `betas`, the only optional argument of the `anthropic_beta_bedrock_memory_store` data source in the Anthropic Terraform provider. That data source retrieves a memory store, a named container for agent memories. `betas` is a List of String, and its values are sent in the `anthropic-beta` header. They replace nothing: they go in addition to `managed-agents-2026-04-01`, which is always sent, and in addition to the provider's own `betas`.

```hcl
variable "extra_betas" {
  type = list(string)
}

data "anthropic_beta_bedrock_memory_store" "shared" {
  memory_store_id = "memstore_..."
  betas           = var.extra_betas
}
```

The teammate therefore has no need to list `managed-agents-2026-04-01` in that variable.